**Okay, my search found the right passage. Now what? Do I hand Claude the embedding, or how does it get to use what I retrieved?**

You give Claude the text. The last step of a retrieval-augmented generation (RAG) pipeline takes two things, the user's question and the most relevant text chunk that the search returned, combines them into one prompt, and sends that prompt to Claude.

Embeddings, the number lists compared in the vector database, were the means of finding that chunk by semantic similarity. The chunk itself then serves as context for generating an accurate response. For a question about engineering work, for example, the prompt would include the report's software engineering section.